# How to isolate a TLS failure on a new self-hosted Agent Proxy

Use these steps when Claude Code sessions' requests fail through a new or updated self-hosted Agent Proxy. One cause is the proxy's TLS key exchange, which a program in a session, a server, a firewall, or a TLS-inspecting device can refuse.

1. **Leave the protections standing.** While you fix a setup error, keep the proxy and its rules in place, and open only the network paths listed for the Agent Proxy.
2. **Deal with certificate authority (CA) errors separately.** Messages such as `not a CA`, `lacks a subject key identifier`, `omits CertSign`, `the CA's key must be RSA`, or `combined CA PEM` have their own fix. Follow the procedure for replacing the serving CA, but use only the two new `interception-ca` files.
3. **Rule out the other explanation for your symptom.**
   * For a 502 with `target TLS handshake failed`, first rule out the certificates the proxy trusts.
   * For a 403 from a host, which a firewall in front of the host can cause, first check the request's credentials.
   * For an `agent_proxy_mitm_handshake_failed` log line, first check that the program trusts the interception CA.
4. **Test the earlier key exchange.** Set this environment variable on each copy of the proxy and restart it. The change affects the whole proxy and switches it to the key exchange of its earlier releases.

   ```text
   SELF_HOSTED_AGENT_PROXY_DISABLE_STRONG_TLS=true
   ```
5. **Repeat the request that failed.** If it still fails, remove the variable and restart the proxy again.
6. **Undo the change later if it helped.** Once the program, server, or device accepts the default key exchange, remove the variable and restart the proxy.